**The `tool_reference` block (Claude Messages API)**

`tool_reference` is a block type that can be included in the `content` array of a `tool_result` block in the Claude Messages API. It has `type: "tool_reference"` and a `tool_name` of 1 to 256 characters matching `^[a-zA-Z0-9_-]{1,256}$`. It also accepts an optional `cache_control`.

```json
{
  "type": "tool_result",
  "tool_use_id": "example_id_5",
  "content": [
    {"type": "tool_reference", "tool_name": "get_weather"}
  ]
}
```